**Comparison: Claude Enterprise and the Claude Platform in Claude Compliance API integrations**

IT and security teams on both Claude Enterprise and the Claude Platform can send Claude data to security and compliance tools they already use. Anthropic's Claude changelog puts the number of such Claude Compliance API integrations at over 100. The two offerings share access to these integrations but differ in which data a connected tool can be given.

| | Claude Enterprise | Claude Platform |
|---|---|---|
| Can send Claude data to over 100 tools | Yes | Yes |
| Activity events available | Yes | Yes |
| Conversation content available | Yes | No |

Activity events are common to both offerings. Conversation content is where they part. Anthropic states the limit directly: "The Claude Platform makes only activity events available." A tool connected from the Claude Platform therefore does not receive conversation content through these integrations.

On the Claude Enterprise side, the broader set of data comes with a stated precondition. Claude can make conversation content and activity events available to a tool once the organization's Primary Owner turns on the Claude Compliance API and the tool is connected. Enabling the API is the Primary Owner's step, and connecting the particular tool is a second step that is also required.